Skills, the reusable instructions that teach Claude how to do something, are described by Anthropic as a way to capture a particular kind of knowledge. Its December 19, 2025 article "Extending Claude's capabilities with skills and MCP servers" says they hold "the knowledge that would otherwise live in your head, or that gets re-explained every time someone new joins the team." The same article contrasts them with Model Context Protocol (MCP), which supplies connectivity to external tools.